`AsyncTools` is the field of `anthropic.BetaSessionNewParams` that enables async tools when a Claude Managed Agents session is created with the Anthropic Go SDK. Its type is the union `anthropic.BetaManagedAgentsSessionAsyncToolsParamsUnion`. Setting the union's `OfEnabled` variant to a pointer to an empty `anthropic.BetaManagedAgentsSessionAsyncToolsEnabledParams` turns the feature on for the session that `client.Beta.Sessions.New` starts.

```go
AsyncTools: anthropic.BetaManagedAgentsSessionAsyncToolsParamsUnion{
    OfEnabled: &anthropic.BetaManagedAgentsSessionAsyncToolsEnabledParams{},
},
```